Pass is one of three results, alongside warn and fail, that Claude's skill and plugin scanning returns on Enterprise plans after a third-party skill or plugin is uploaded or edited. It means the scan didn't find the threat it looks for, which is a skill or plugin built to misuse the access it's given. A pass is not a guarantee that the skill is safe in every respect.